**Q: I contribute through a GitHub fork. I assumed Claude Code's `/ship` would push to my fork and open the pull request upstream for me. Is that how it works?**

No. From a fork, you do the first two steps by hand: push the branch and open the pull request yourself. After that, run `/ship` in Claude Code.

There is one more condition if you want a watch, which is the ongoing work that Claude does on the pull request from your session. For the watch to start, your checkout needs a remote for the repository that the pull request goes to, in addition to the remote for your fork. Make sure that remote exists before you run `/ship`.